Open connections left over from a revoked connect token are no reason to pause a Claude Enterprise MCP tunnel leak response: once the revoke succeeds, move to the next step right away. Repeated failure is handled differently. After a second failed attempt to revoke the leaked setup or connect token, switch to the procedure for responding to a compromised MCP tunnel.